**Why bother with a system-role message mid-chat? Can't I slip my rule into a user message?**

You can, and it will be followed as an instruction, but with a different priority. On Claude models that support mid-conversation system messages, such as `claude-opus-5-6`, a `user` message is treated as coming from the end user, and a `system` message as coming from you, the operator of the application. If the two disagree, the system instruction takes precedence.

So for operator-level facts and constraints that must hold even when the end user requests something else, append a `{"role": "system"}` message to `messages` in the Messages API. You get operator priority and avoid the prompt cache miss that comes from editing the top-level `system` field.